# How to retry Zoom API calls after an HTTP 429

The Zoom plugin in Anthropic's knowledge-work-plugins repository describes exponential backoff with jitter as the simplest way to handle Zoom's 429 Too Many Requests responses. Backoff lengthens the wait after each failure, and jitter adds a random extra amount to that wait.

**Step 1: Read the headers.** According to the plugin's rate limiting guide, `X-RateLimit-Category` names the category (`Light`, `Medium`, `Heavy` or `Resource-intensive`), and `X-RateLimit-Type` is either `QPS` (per-second) or `Daily-limit`. `X-RateLimit-Limit` gives the maximum requests in the current window, and `X-RateLimit-Remaining` gives how many are left.

**Step 2: Identify the reset time.** `X-RateLimit-Reset` is a Unix timestamp for the per-second reset. `Retry-After` is an ISO 8601 datetime for the daily reset.

**Step 3: Branch on `Retry-After`.** The guide's function treats that header as the sign of a daily limit. It sleeps and retries only when the wait is positive and under 86,400,000 ms (24 hours), and throws otherwise. Without the header, it waits `Math.pow(2, attempt) * 1000` ms plus up to 20% jitter. After five attempts, the default, it gives up.

```javascript
async function callZoomAPI(url, options, maxRetries = 5) {
  for (let attempt = 0; attempt < maxRetries; attempt++) {
    const response = await fetch(url, options);

    if (response.status === 429) {
      // Check for daily limit (Retry-After header)
      const retryAfter = response.headers.get('Retry-After');
      if (retryAfter) {
        const waitMs = new Date(retryAfter) - Date.now();
        console.warn(`Daily limit hit. Retry after: ${retryAfter}`);
        if (waitMs > 0 && waitMs < 86400000) {
          await sleep(waitMs);
          continue;
        }
        throw new Error(`Daily rate limit hit. Retry after ${retryAfter}`);
      }

      // Per-second limit — exponential backoff with jitter
      const baseDelay = Math.pow(2, attempt) * 1000;
      const jitter = baseDelay * 0.2 * Math.random();
      const delay = baseDelay + jitter;
      console.warn(`Rate limited. Retrying in ${Math.round(delay)}ms (attempt ${attempt + 1})`);
      await sleep(delay);
      continue;
    }

    return response;
  }
  throw new Error('Max retries exceeded for Zoom API');
}

function sleep(ms) {
  return new Promise(resolve => setTimeout(resolve, ms));
}
```